A crossword publisher is preparing an AI agent that test-solves puzzles before they go to print. Its developer must provision the agent's cloud workspace from Java and then record an identifier for it, but isn't sure what comes back or how to recognize the right value in a log.

The Claude Managed Agents term for this workspace is an environment, and the Anthropic Java SDK creates one through the beta namespace:

```java
var environment = client.beta().environments().create(EnvironmentCreateParams.builder()
    .name("my-dev-env")
    .config(BetaCloudConfigParams.builder()
        .networking(BetaLimitedNetworkParams.builder()
            .allowPackageManagers(true)
            .allowMcpServers(true)
            .build())
        .build())
    .build());
System.out.println("Environment ID: " + environment.id()); // env_...
```

`environment.id()` returns the identifier, which starts with `env_`. In-code creation like this is for cases that require programmatic provisioning; the recommended route is a version-controlled file synced with `ant apply`.